# Design note: why the SSH client in use matters in Claude Desktop

Claude Desktop makes SSH remote session connections with either its built-in SSH client or the device's OpenSSH client. The `sshTransport` setting bears on the choice, but the app can end up on the built-in client for reasons outside that setting.

## Reasons the built-in client is used

For a host that needs OpenSSH, the error card's title shows the reason:

| Reason | Card title |
| - | - |
| No usable OpenSSH client was found | "Ask your IT team to install Microsoft OpenSSH 9.4 or newer, then quit and reopen Claude" |
| The device couldn't start OpenSSH earlier in this run of the app | "Quit and reopen Claude; if this comes back, ask your IT team to let Claude use the system OpenSSH client" |
| Configuration from the Enterprise Admin Console or a bootstrap server hasn't loaded | "Check your network or VPN and try again, or quit and reopen Claude" |

On Windows, `sshTransport` has no say when a device has no `sshClientPath`, no usable OpenSSH client, and no `ssh-keygen.exe` on the user's `PATH`: the built-in client is used. Claude Desktop 6.6395.0 or later then runs Git for Windows' `ssh-keygen.exe` from `Program Files\Git\usr\bin` if it exists.

## Host key failures differ by client

The built-in client depends on `ssh-keygen`. If it can't run that program, even a known key fails the check, which the connection test reports as "Host key changed or not trusted". A device that blocks `ssh-keygen`, for example through application control, must allow it.

The OpenSSH client follows `StrictHostKeyChecking yes` where it applies to the host, so a terminal connection doesn't record the key. Check the key and add it to the system-wide `known_hosts` file, or give the host a certificate from your host certificate authority.